**Q: So if my standard says "rational numbers", a whole-number-only problem set wouldn't pass the `k12-lesson-plan-creation` rules. Correct?**

Correct. The math reference of Anthropic's `k12-lesson-plan-creation` skill treats a standard's number domain as part of the required variety in a problem set. If the standard or the SWBAT (the plan's learning-goal statement) says rational numbers, at least one required problem must use fractions or decimals, and whole-number-only sets do not cover it. A related rule makes gaps easy to spot. The plan states once which problem carries each structural case, meaning each problem type from baseline to hardest, with the exit ticket included. The stated aim is that a coverage gap is visible at a glance, both to Claude and to the teacher.